**Fetching back an uploaded original fails**

An accounting tool uploads expense spreadsheets for Claude to analyze. The developer adds a "get original" button that pulls the spreadsheet back from Anthropic's storage, and every click ends in a 400 error.

The Files API marks files you upload with `"downloadable": false`, and a download attempt on one returns 400. Only files created by skills or by the code execution tool, which runs code in a sandboxed container, can be downloaded. Their metadata shows `"downloadable": true`.

She keeps originals in her own storage and downloads only generated output, such as a spending chart. That file's `file_id` appears in the `bash_code_execution_tool_result` content block of the Messages response that created it. In the Python SDK:

```python
file_content = client.files.download(file_id)

file_content.write_to_file("spending_chart.png")
```